**I've tapped through every menu in the Claude app on my iPhone and can't find a way to download my chat history. Where is it hiding?**

It isn't there. An export can't be run from Claude for iOS, and the same goes for Claude for Android. You need the Claude web app or Claude Desktop. From either one:

1. Go to Settings > Privacy.
2. Click "Export data".

That starts a data export of your user information and chat history, and a download link arrives by email once it has been processed. These steps apply to individual users on Free, Pro, Max, and Ultra plans. On a Team or Enterprise plan, an organization Owner or Primary Owner has to turn on member exports first.